**Q: Am I right that Tines found wiring Claude in through Amazon Bedrock fairly painless, security side included?**

Yes, by Tines' own account. Stephen O'Brien, who leads the Product team at the workflow automation company Tines, said in Anthropic's case study that "Amazon Bedrock made integration straightforward from a technical, security, and infrastructure perspective." He added: "We love that it didn't expand our risk envelope." Tines already runs on Amazon Web Services, where Claude is offered, and it had chosen Claude in Amazon Bedrock because that availability addressed its strict security requirements. The case study says the integration validated that choice.